**Reference card: prompt caching multipliers across Claude models**

Prompt caching lets the Claude API reuse a prompt prefix that a recent request stored. Every active Claude model supports it in both forms: automatic caching (a top-level `cache_control` field) and explicit breakpoints (`cache_control` on content blocks). Among active models, switching changes the rates rather than the available methods. Each rate below is a multiple of the model's base input token price.

**Writes depend on the TTL, the entry's lifetime.**

| TTL | How automatic caching selects it | Multiplier |
| --- | --- | --- |
| 5 minutes | Default: `{ "cache_control": { "type": "ephemeral" } }` | 1.25x |
| 1 hour | `{ "cache_control": { "type": "ephemeral", "ttl": "1h" } }` | 2x |

**Reads depend on the model.** Quoting one read rate for all Claude models is a mistake.

| Models | Multiplier | Sample price per million tokens |
| --- | --- | --- |
| Claude Fable 5.2, Mythos 5.2, Fable 5.1, Mythos 5.1 | 0.025x | Fable 5.1: $0.25 on a $10 base |
| Claude Opus 5.6, Opus 5.5, Sonnet 5.6, Sonnet 5.5 | 0.05x | Sonnet 5.5: $0.10 on a $2 base |
| All other models | 0.1x | Sonnet 5: $0.20 on a $2 base |

Sonnet 5.5 and Sonnet 5 share a base price, yet a cache read on Sonnet 5 costs twice as much.

**Other modifiers still count.** The write and read multipliers stack with the Batch API discount, long context pricing and data residency.

**Cached tokens count as prompt length.** Where a model is priced by prompt length, both cache reads and cache writes add to that length. Claude Haiku 5.5 is such a model: its cache reads cost $0.01 per million tokens for prompts up to 100,000 tokens and $0.05 for prompts over that size.